Arjun, a freelance DevOps consultant, is connecting a client's GitHub workflow to Claude through Amazon Bedrock. He looks through the list of inputs for a place to type the service address and finds none. The client has also mentioned that they may want a different address later.

The Claude Code Base Action, which runs Claude Code inside GitHub Actions, works out the address itself. It builds the Bedrock API endpoint URL automatically from the `AWS_REGION` environment variable. For the region `us-west-2`, the result is:

```
https://bedrock-runtime.us-west-2.amazonaws.com
```

So Arjun has no endpoint to enter for the usual case. He needs the right region in `AWS_REGION`, OIDC authentication, and `use_bedrock: "true"` on the action.

When the client does want another address, he can override the constructed URL by setting the `ANTHROPIC_BEDROCK_BASE_URL` environment variable.